**When old history can be dropped in an async tool conversation**

History that you kept on the Claude Messages API can be discarded once a later `compaction` block meets two conditions: it contains a summary, and no async call was running at it. Everything before that block can then go. Mid-conversation tool changes made by `tool_addition` or `tool_removal` blocks in the discarded messages are undone as a side effect. A block without a summary doesn't qualify, since the API ignores it and the originals must stay. You recognize that case in `compact_20260112` threshold compaction by the block's `content` being `null`.